# Troubleshooting session tagging, forking and rewinding in the Python Agent SDK

These entries cover failures with `tag_session()`, `fork_session()` and `ClaudeSDKClient.rewind_files()` in the `claude-agent-sdk` package.

**`tag_session()` raises `ValueError`.** Two causes are possible. The `session_id` may not be a valid UUID, or the tag may have become empty. Tags pass through Unicode sanitization before storage, so check what your string contains as well as its length. If you meant to remove a tag, pass `None`.

**`fork_session()` raises `ValueError`.** This function copies a transcript into a new session, and it rejects the request in these cases:

- `session_id` is not a valid UUID.
- `up_to_message_id` is not a valid UUID.
- The session contains no messages.
- `up_to_message_id` is well formed but matches no message in that transcript.

For the last case, take the value from the `uuid` of a message that `get_session_messages()` returns for the same session.

**Either function raises `FileNotFoundError`.** The session could not be located. Confirm the ID, and check any `directory` argument that you passed. Dropping `directory` widens the search to all project directories.

**The fork contains the whole conversation instead of the early part.** The call had no `up_to_message_id`, and a full copy is the default. Set it to the UUID of the last message you want to keep. That message itself is included in the copy.

**`rewind_files()` does not restore anything.** `rewind_files(user_message_id)` is an async method on `ClaudeSDKClient` that returns files to their state at a given user message. It depends on file checkpointing, so `enable_file_checkpointing=True` must be set. In a forked session there is a further limit: checkpoints from the original session are not carried over, which puts any checkpoint captured before the fork out of reach.